**Q: I've got a script that calls `mcp-inspector --cli` ten times in a row against one server, and next I want to test subscriptions. Is there a way to stay connected between commands?**

Not with the MCP Inspector CLI client, but the mcpdo connection client does exactly this. Each `--cli` run connects to the Model Context Protocol (MCP) server, sends the one request named with `--method`, prints the result and exits, so your ten commands make ten separate connections.

mcpdo connects once and keeps the connection open between commands. Choose it when you run several commands against the same server, or when a flow spans one session, as tasks, subscriptions and elicitation do. For a single self-contained check, such as one `tools/list` in CI, the Inspector CLI remains a good fit.